Token issuing changes hands when you self-host Claude Managed Agents: the issuer is your server, not Anthropic. In practice, you have the server sign a token per agent. What this arrangement replaces is the hosted service's workload authorization grants, which Anthropic signs and which aren't available on a self-hosted server. Review any code that expects such a grant before you move the application.